Henrik studies soil fungi and asked an AI for follow-up experiments. The suggestions could have come from any introductory textbook, and two needed equipment his lab doesn't own. When he explained his setup the answers improved, but he doesn't want to repeat that explanation every session. The Claude Academy course AI Fluency for Scientists (beta) names the cause: AIs tend to give generic answers unless they have context about your work. Its part titled "Give AI the context and goals it needs" shows what an AI needs to know to be helpful and how to make that context persist between sessions. By the end of it, Henrik would have an AI that already knows his research, methods and goals, plus five experiments to try with it.